**`fallbacks` on a Claude API message thread**

`fallbacks` is the request parameter for server-side fallback, which lets another model answer in place of the one you requested. It is available with message threads (beta) on the Claude API. Its presence is an all-or-nothing choice made when the thread is created: every request of the thread carries `fallbacks`, or none does. The value itself may differ from one request to the next. If a continue request adds `fallbacks` to a thread created without it, or drops it from a thread created with it, the API returns a 400 error with the code `thread_fingerprint_mismatch`.